**Style guide excerpt: rules for Claude API streaming code in TypeScript**

**Rule 1. Name the stream, then iterate it.** Assign the result of `client.messages.stream(...)` to a constant and consume it with `for await`. Branch on `event.type` before reading any other field.

```typescript
const stream = client.messages.stream({
  model: "claude-opus-5-6",
  max_tokens: 64000,
  thinking: { type: "adaptive", display: "summarized" },
  messages: [{ role: "user", content: "Analyze this problem" }],
});

for await (const event of stream) {
  if (event.type === "content_block_delta" && event.delta.type === "thinking_delta") {
    process.stdout.write(event.delta.thinking);
  }
}
```

**Rule 2. Read the field that matches the delta type.** A delta is one increment of streamed content. A `"thinking_delta"` holds its content in `event.delta.thinking`. Code that reads `event.delta.text` in that branch is using the field for `"text_delta"`.

**Rule 3. Match `thinking` to the model.** Write `thinking: {type: "adaptive"}` for Fable and Mythos 5/5.1/5.2, Opus 4.6+ and Sonnet 4.6+. Reserve `thinking: {type: "enabled", budget_tokens: N}` for models older than those.

**Rule 4. Never carry a budget across a model upgrade unchecked.** A request containing `budget_tokens` fails with a 400 on Claude Opus 5.6, Claude Sonnet 5.6 and Claude Opus 5.5. When retargeting code at one of them, replace the budget with the adaptive object or remove `thinking` altogether. Do not substitute `disabled`, which those three models also answer with a 400.

**Rule 5. Use block starts for headings.** A label that announces reasoning or the answer belongs in the `content_block_start` branch. Switch on `event.content_block.type` there, and print `[Thinking...]` for `"thinking"` and `[Response:]` for `"text"`.